**How does a reviewer get from a Safety Case to the conversation behind it? Is the text embedded?**

The text isn't embedded. In Enterprise Frontier Safeguards (EFS, in beta), a Safety Case holds references to the related Transcripts, and a Transcript is the readable copy of a prompt and response. Your reviewer follows the reference and reads the exchange there.

What the case itself carries is identifiers and details, such as:

- status
- timestamps
- policy categories
- any enforcement action taken

Safety Cases belong to a category called Safety Correspondence, together with Safety Notices and the Safety Case Responses that your team writes. Nothing in that category ever contains your prompts or responses. When you select a bucket for Safety Cases, Transcripts are delivered to that same bucket.